**Always allow for Microsoft 365 write tools on Team and Enterprise plans**

Always allow is available only conditionally on Team and Enterprise plans. Claude asks each time before using a Microsoft 365 tool that sends or changes something, unless the admin set that tool to Always allow on or after November 9, 2026, or the organization first added the connector after November 9, 2026. In those cases a user can choose Always allow if the admin permits it, and a choice made earlier can take effect right away. Organizations that have enabled HIPAA don't get these exceptions. "Automatically approve" mode and some scheduled tasks follow different rules.